# Troubleshooting: missing work in Claude Desktop (Claude for Government)

The Chat, Advanced file analysis, Cowork, and Code settings below are in the **Product availability** category of the **Config** page in the admin portal. All four are on by default, so check whether someone turned one off.

**A member cannot open earlier chats.** Look at **Chat in Claude Desktop**, which allows chatting with Claude for quick questions and drafting. Without Chat, existing chats cannot be opened.

**Claude cannot read an attached Excel workbook.** Reading Word, Excel, or PowerPoint files attached in Chat or kept in a skill depends on **Advanced file analysis in Chat**, which lets Claude run sandboxed code for data analysis. Having it on is not enough: **Shell commands** and **Chat in Claude Desktop** must both be on too.

**Chat or file analysis is off, yet a member still has it.** From November 10, 2026, turning off either setting has no effect for members who have Cowork on Claude Desktop 4.29.0 or later.

**Cowork appears but its tasks never run.** **Cowork in Claude Desktop** lets members hand Claude longer work, such as research, analysis, and drafting documents, which it carries out on its own. With the setting off, members cannot continue their Cowork tasks. Versions earlier than 1.30096.1 can keep showing Cowork while it is off, without running its tasks.

**A member cannot find anything named Cowork.** Claude Desktop 19.28495.0 or later calls the feature "tasks". The **Config** page still says Cowork.

**An existing Code session cannot be continued.** Check **Code in Claude Desktop**, which lets members write and run code with Claude Code inside the desktop app.